The extend template of the design-system skill in Anthropic's Design plugin is used when proposing a new component. It starts with the problem, meaning the user need or gap, and a table of related existing components that explains why each is not enough. The proposed design follows, with API/props, variants, states and the color, spacing and typography tokens used. Accessibility comes next, and open questions close it, such as decisions that need design review and edge cases to resolve.